**URL, title and HTTP status in one line**

Three values tell Claude how a page load went: `Navigated to {url} — {title} (HTTP {status})`. The URL part deserves attention, since the SDK never parses it. Embedded credentials, `data:` contents and `file:` paths are passed along to Claude. In the beta browser toolset of the Python and TypeScript SDKs, the line comes from your driver's `navigate` member, which returns a `BetaBrowserNavigateResult`.